A film archive has a large backlog of catalog entries to write. A fast model drafts each one with occasional direction from a more capable model, and the developer wants to submit them in bulk yet still see what every film cost.

Batch processing supports the advisor tool (`advisor_20260301`, in beta with the header `advisor-tool-2026-03-01`), the feature that lets an executor model consult an advisor model mid-generation. Each batch item reports its own `usage.iterations` array.

That array gives the per-film breakdown. Iterations with `type: "advisor_message"` are billed at the advisor model's rates, and those with `type: "message"` at the executor model's rates. The top-level `usage` fields count executor tokens only, so cost tracking for the archive should read `usage.iterations` on every item instead of relying on the totals.